Intuit Accountant Suite, a Claude connector for accounting and bookkeeping firms, supports working on more than one client without starting over. A user can switch from one client to another within a single Claude conversation. While doing so, the same role-based access and control stays in place, so the move between QuickBooks client books keeps the access tied to the user's role.